A reader who opens an earnings update built on this layout meets a one-page summary first, then two pages breaking down the results in detail, then two pages on key metrics and guidance. The headings are Earnings Summary (page 1), Detailed Results Analysis (pages 2-3) and Key Metrics & Guidance (pages 4-5). This order comes from `report-structure.md`, the template in the earnings-analysis skill of Anthropic's anthropics/financial-services GitHub repository.